**A Claude Code behavior that depends on the model on Amazon Bedrock**

Switching between Claude models on Amazon Bedrock can change whether Claude Code's prompts are cached, because Bedrock's support differs from one model to another. The feature involved is prompt caching. On most other providers it behaves consistently, so the per-model check matters specifically for Claude Code sessions that run on Bedrock, the provider selected with the `CLAUDE_CODE_USE_BEDROCK` variable.